Priya maintains a Claude Code plugin for her data team and wants to teach Claude their release routine, but she keeps jumping between writing instructions, making folders and trying prompts with no fixed order. The skill-development skill in the plugin-dev plugin, published in the GitHub repository anthropics/claude-plugins-official, sets out an order for building a skill, which is a self-contained package of knowledge, workflows and tools that extends Claude. Its implementation workflow has eight steps:

1. Understand use cases
2. Plan resources
3. Create structure
4. Write SKILL.md
5. Add resources
6. Validate
7. Test
8. Iterate

Following it, Priya thinks through usage and needed files first, then builds the directories, writes the required SKILL.md file and fills in the supporting material. She finishes by checking the result, confirming that it loads when expected, and improving it from real use.